What goes into an agent that works with GitHub through MCP on Claude Managed Agents (beta)? In the Anthropic Java SDK the recipe has five parts on `AgentCreateParams.builder()`. A name comes from `.name("GitHub Assistant")` and a model from `.model(BetaManagedAgentsModel.of("claude-opus-5-6"))`. One `.addMcpServer(...)` call declares the GitHub server. Then `.addTool(...)` runs twice, first with the agent toolset, `BetaManagedAgentsAgentToolset20260401Params`, and again with the MCP toolset, `BetaManagedAgentsMcpToolsetParams`. The built parameters are passed to `client.beta().agents().create(...)`, which should be run once during setup, with the returned ID reused for later sessions.